**Seeing each step an agent took**

For weeks Hana has been printing timestamps around her TypeScript research agent, built on the Claude Agent SDK, to work out where the time goes. The log lines are hard to line up, and she wants a step-by-step timeline.

The Agent SDK's OpenTelemetry tracing provides one. With `CLAUDE_CODE_ENHANCED_TELEMETRY_BETA=1` set, every step of the agent loop becomes a span, a timed unit of work that she can open in her tracing backend. Telemetry and a traces exporter must be switched on too:

```typescript
const options = {
  env: {
    ...process.env,
    CLAUDE_CODE_ENABLE_TELEMETRY: "1",
    CLAUDE_CODE_ENHANCED_TELEMETRY_BETA: "1",
    OTEL_TRACES_EXPORTER: "otlp",
    OTEL_EXPORTER_OTLP_PROTOCOL: "http/protobuf",
    OTEL_EXPORTER_OTLP_ENDPOINT: "https://collector.example.com:4318",
  },
};
```

She spreads `process.env` because `env` replaces the inherited environment in TypeScript. Tracing is in beta, so span names and attributes may change between releases, and saved queries that depend on them may need updating.